A technical writer is auditing a folder of help articles and wants each one reviewed without the reviewer being swayed by earlier discussion. He has been opening a fresh session for every article and copying the instructions in each time.

A dynamic workflow in Claude Code (CLI v2.1.154 or later) gives him that separation automatically. In a dynamic workflow, Claude writes a script that spawns subagents, and each subagent is a full Claude Code agent. It starts with a clean context and sees only the prompt that the script gives it, so the earlier conversation does not carry over.

Two things are common to all of them. Every subagent works in his session's working directory, where the articles sit, and every subagent uses the tool allowlist (the set of permitted tools) that he configured. Expect substantially higher token use than with one agent.